**Q: What is Grasp? I saw it in the Claude marketplace.**

Grasp is a connector for private-market deal research. A connector here means an add-on that gives Claude a set of tools for working with an outside service's data. The Claude marketplace listing sums up Grasp's purpose in one line: "Find, screen and analyse private-market opportunities." The work happens inside Claude, where Grasp's tools build lists, query data tables and look up companies and contacts. According to the listing, the database behind it covers companies, buyers and deals. The marketplace page has an "Add to Claude" link for adding it.